**Five whole numbers from a nutrition label**

Calories, total fat, cholesterol, total carbohydrates and protein are the values that the Claude Cookbook's vision-with-tools recipe extracts from a label image using the Claude API in Python. Each one is declared with `"type": "integer"` under the keys `calories`, `total_fat`, `cholesterol`, `total_carbs` and `protein`, and every key appears in the schema's `required` list. The custom tool that holds these fields begins as follows:

```python
"name": "print_nutrition_info",
"description": "Extracts nutrition information from an image of a nutrition label",
```

The tool's name, as the first line shows, is `print_nutrition_info`.